A support lead posts in Slack that the checkout page shows the wrong currency for some customers. Three people add reproduction steps and guesses about the cause. Normally Priya, the engineering manager, would now rewrite the whole thread into a task description so that someone could begin coding a fix.

With Claude Tag, the rewrite is unnecessary. Claude Tag puts Claude inside Slack, and it lets a team hand off a coding task directly from a bug report or a feature discussion. Priya tags Claude in the thread, and Claude can spin up a Claude Code session using the surrounding context.

Claude Code is the agentic coding tool that understands a codebase, executes commands and handles development workflows through natural language. Started this way, the session draws on what the team already said in the Slack thread about the currency bug.